Transferring ownership of Zoom clips uses the Transfer clips owner API, which is listed under the classic OAuth scope `clips:write:admin` but not under `clips:write`. Both scopes share the other management APIs: uploading a clip file, uploading multipart files, initiating and completing a multipart upload, deleting a clip (a soft delete), deleting a comment and removing a collaborator. The Zoom plugin for Claude, hosted in anthropics/knowledge-work-plugins, records this in its `classic-scopes.md` reference.